# Clearing Claude's knowledge of your writing in Outlook

Someone who wants Claude to forget how they write email can erase it with one selection. The action wipes what Claude picked up from their edits on the current device, Claude's scratchpad, and the style guide that shapes drafts to their voice. To find it, open Settings in the Claude for Outlook add-in, go to Writing style, and choose "Delete what Claude has learned about my writing". Users on Pro, Max, Team, and Enterprise plans or on a third-party platform connection have the add-in; Free plan users do not.